**Q: "Log in to your account" is right and "Login to your account" is wrong, yes? Checking before I run our copy through `/brand-review`.**

Yes. The brand-review skill in Anthropic's Marketing plugin recommends maintaining a list of preferred terms with their incorrect alternatives, and its own list uses "log in" for the verb. The single word "login" is the noun or adjective form.

Two related pairs follow the same pattern. The verb is "sign up", while "signup" is the noun form. The verb is "set up", while "setup" is the noun or adjective form. A sentence such as "Set up your account" therefore takes two words.